Theo is building a release-notes helper in TypeScript and wants to show progress while Claude Code works, not a blank screen followed by one block of output.

The TypeScript Agent SDK's `query()` function fits. It is the SDK's primary function for interacting with Claude Code, and it creates an async generator that streams messages as they arrive. Its signature is:

```typescript
function query({
  prompt,
  options
}: {
  prompt: string | AsyncIterable<SDKUserMessage>;
  options?: Options;
}): Query;
```

`prompt` is required and is either a string or an async iterable of `SDKUserMessage` values for streaming mode. `options` is an optional configuration object. The returned `Query` can be consumed with `for await`:

```typescript
import { query } from "@anthropic-ai/claude-agent-sdk";

for await (const message of query({ prompt: "Draft the release notes" })) {
  console.log(message);
}
```

Theo replaces `console.log` with code that updates his display each time a message comes in.